# Worked example: a customer page for the Zoom Cobrowse SDK

The zoom-cobrowse-sdk skill, in the partner-built Zoom plugin of the anthropics/knowledge-work-plugins repository, includes a customer-side page that loads the SDK from a CDN. The script comes from `https://us01-zcb.zoom.us/static/resource/sdk/${ZOOM_SDK_KEY}/js/2.13.2` and is available under the global name `ZoomCobrowseSDK`. The hosting site must meet the skill's network rules: HTTPS (HTTP only on loopback or local development hosts), cross-origin requests allowed to `*.zoom.us`, and CSP headers that allow Zoom domains.

```javascript
let sessionRef = null;

const settings = {
  allowAgentAnnotation: true,
  allowCustomerAnnotation: true,
  piiMask: {
    maskCssSelectors: ".pii-mask",
    maskType: "custom_input"
  }
};

ZoomCobrowseSDK.init(settings, function({ success, session, error }) {
  if (success) {
    sessionRef = session;
    session.on("pincode_updated", (payload) => {
      alert(`Share this PIN with agent: ${payload.pincode}`);
    });
    session.on("session_started", () => console.log("Session started"));
    session.on("agent_joined", () => console.log("Agent joined"));
    session.on("agent_left", () => console.log("Agent left"));
    session.on("session_ended", () => console.log("Session ended"));
  } else {
    console.error("SDK init failed:", error);
  }
});
```

The two annotation flags let agent and customer both draw on the shared screen. The `piiMask` setting hides from the agent any sensitive input carrying the `pii-mask` class; the skill's page applies it to SSN and credit card fields.

Five listeners follow. The one for `pincode_updated` matters most, because `payload.pincode` is the PIN that the customer passes on and that the agent should use to join. The other four report the session starting and ending and the agent joining and leaving.

Initialization does not begin cobrowsing. When the customer clicks the start button, the page fetches a customer JWT from the token server with `role: 1` and then starts the stored session:

```javascript
sessionRef.start({ sdkToken: token });
```